Prompts, responses, and files go to the organization's inference provider, while the user list and the settings saved by administrators are held by Anthropic. That is how data is divided when Claude Desktop 3P is deployed with the Enterprise Admin Console. After a user signs in with a work account, Claude Desktop fetches the settings meant for that user and directs each model request to the provider the organization chose.